An admin tool for a property management firm has a "remove guidance" button for its Slack assistant. Clicking it sets the value to null and sends the update, yet the old guidance is still there afterward.

The likely cause is the client dropping the field. In the Claude Tag API (beta, Claude Enterprise organizations only), that guidance is a Bundle's instructions, changed by sending `instructions` to Update Bundle. A `null` in the JSON body does clear them, but some clients leave a `null` field out of the request. A field that is left out changes nothing, so the stored text survives.

The button should send an empty string, which also clears the instructions and avoids the problem:

```json
{"instructions": ""}
```

In C# and Go the field is named `Instructions`.